A solo in-house attorney at a startup has thirty minutes booked with her outside firm tomorrow. She wants to leave the call with decisions made and not merely a status report.

She should say so when she asks for the briefing. The `matter-briefing` skill, in the litigation-legal plugin of Anthropic's claude-for-legal repository, has a section called "For the conversation" that depends on the user stating a purpose. The skill's own example of such a request is "brief me before the call with outside counsel."

When a purpose is given, Claude is told to tailor that section to three things: questions to ask, decisions to get, and updates to extract. When no purpose is given, the section is omitted. Running `/matter-briefing` with only the slug, the matter's short name, would therefore produce a briefing without this call preparation.